For uptime, Priority Tier on the Claude API has a target of 99.5 percent, supported by prioritized computational resources. The prioritized treatment extends only as far as the organization's committed capacity: requests past that amount are served at standard tier, the default tier with best-effort availability. Priority Tier is part of service tiers, which are legacy, and it is usable only by organizations with an existing commitment, since Anthropic no longer offers commitments for purchase.